**Incident review: a backfill job crowded out a chat product on the Claude API**

*Background.* In this illustrative case, one organization ran a chat product and a data backfill in two workspaces. Its limit for the model was 2,000,000 input tokens per minute. Neither workspace had its own limit.

*What happened.* The backfill consumed most of the organization's input capacity, and chat requests began returning 429 errors.

*Diagnosis.* The team logged the `anthropic-workspace-id` response header. It carries the ID of the workspace that the API key or access token resolved to, which is the workspace the request counted against. The heavy traffic came from the backfill workspace.

*Fix.* An organization can set spend and rate limits for each workspace to protect its workspaces from overuse. The team limited the backfill workspace to 1,500,000 input tokens per minute. At that ceiling, 500,000 remain for the other workspaces. The limit reserves nothing for the backfill: when it uses 1,000,000, the others have 1,000,000, and when it is idle they have all 2,000,000.

*Rejected option.* Giving chat a workspace limit above 2,000,000 would not have helped, because workspace limits can't raise the organization's limits.

*Follow-up.* The team now uses the Rate Limits API, which reads current organization and workspace rate limits and sets workspace rate limits programmatically.

*Platform exceptions.* Per-workspace rate limit configuration is not available on Claude Platform on AWS, so this fix would not apply there. Spend limits are not available for the default workspace on Claude Platform on AWS or on Claude Models on Google Cloud (Anthropic managed).